Every Azure token presented to Anthropic for Claude API federation names the tenant-specific Microsoft Entra issuer and puts the managed identity's object ID in its `sub` and `oid` claims. How a workload gets that token depends on where it runs. Code on App Service, Functions, Container Apps, a VM or a VM Scale Set asks the local token endpoint for its managed identity's token. For a workload on Azure Kubernetes Service (AKS), the route is Entra Workload Identity.